Three Zoom APIs are missing from the classic OAuth write scopes for users: Get Meeting Template detail, Get meeting summary templates and Get a user presence status. Other lookups, such as getting a user, listing users, or reading settings, permissions, a summary or a token, do appear under `user:write` and `user:write:admin`. For the three missing ones, the Zoom plugin for Claude in anthropics/knowledge-work-plugins lists the read scopes `user:read` and `user:read:admin`.